Tomás works on policy for a regional cycling association. He is about to ask for a summary of his collected material on bike lanes, and his draft request names the topic and nothing else.

Anthropic's Claude Cowork product guide gives two tips for research briefs that apply here. The first is to tell Claude Cowork who the reader is and what decision the brief should support, not just the topic. Tomás would therefore say that the brief is for his committee, which must choose one proposal to back. The guide's example prompt likewise names its readers, asking for "a two-page brief for our product leads."

The second tip is to request citations from the start, because, in the guide's words, "retrofitting them is painful." Tomás adds a line to his first request asking Claude Cowork to cite a source file for each claim.